In North America, direct routing to one region with no inference profile is possible for Claude in Amazon Bedrock's Messages API in N. Virginia (`us-east-1`), Ohio (`us-east-2`), and Oregon (`us-west-2`). Those are the regions labeled "In-region only". N. California (`us-west-1`) and Canada Central (`ca-central-1`) do not have the label, yet they share the US endpoint type (multi-region routing within a geography) with the other three. Calgary (`ca-west-1`) has neither option and lists only Global.